**Questions and answers: seeing and controlling what Claude remembers**

*Where can I read what Claude has saved about me?*
In the Claude apps, open Settings > Your Claude and select "Manage" next to **Your memory**. In the older Settings layout, go to Settings > Memory. Memory is stored as individual topics, all listed under **Topics**. Select one to read it.

*How do I correct a mistake?*
Use the edit icon on the topic, or select "Delete" to remove it. A fix in one topic applies to every conversation from then on. You can also tell Claude in a chat what to remember, change, or forget, and your next conversation reflects the update.

*How can I tell which old chat Claude drew on?*
Chat search, available on Pro, Max, Ultra, Team, and Enterprise plans, lets Claude look through previous conversations. When Claude references them through search, it shows citations that link to the original chats, together with an option to delete specific conversations.

*If I delete that conversation, does Claude forget what it learned there?*
No. Memory entries generated from a conversation remain after the conversation is deleted, including when a retention period deletes it. Remove the individual memories separately, which you can do while memory is on.

*Is my memory part of a data export?*
Yes, saved memory is included in data exports. For Enterprise accounts, the organization's data retention policies apply to chat search and incognito chats.

*Can I bring memories over from another assistant, or take mine elsewhere?*
Yes. You can import memories from other AI assistants and export your Claude memory for backup or migration. This feature is experimental and still in active development.